# Rejected, truncated or trimmed: three ways a Claude Fable 5.2 request falls short

Problems after an upgrade to Claude Fable 5.2 on the Messages API take three forms, and each is detected differently.

A **rejected** request returns a 400 error. One cause is the earlier computer use tool: a `tools` entry of type `computer_20251124` fails on every platform except Amazon Bedrock, for Claude Mythos 5.2 as well as Claude Fable 5.2. The replacement is the `computer_toolset_20260801` toolset, which also calls for changes to the agent loop. Another cause is a failed prefix check, meaning that `system`, `tools` or earlier messages were edited mid-conversation and thinking blocks were then sent back. With `prefix_mismatch_behavior` at its default, `"error"`, that request is refused.

A **truncated** request stops early. Thinking tokens are charged against `max_tokens`, so a small limit can be used up by a `thinking` block, leaving `stop_reason: "max_tokens"` and no text. Requests that fit on Claude Fable 5.1 only because a prompt line discouraged thinking are exposed, since Claude Fable 5.2 keeps thinking at `medium` effort and above despite such a line.

A **trimmed** request loses thinking blocks, the model's earlier reasoning. The API drops Claude Fable 5.2 blocks that came from another account, so a stored conversation should be replayed through the account that produced it or a linked account.

One setting turns a rejection into a trim. With the `thinking-binding-controls-2026-08-01` beta header, `prefix_mismatch_behavior: "drop_block"` removes the affected blocks after a failed prefix check and lets the request continue. It is meant only for the period while the edits are being fixed, because dropping blocks can raise output tokens.